**Self-test: Claude API tool settings in four scenarios**

Decide on an answer before reading each solution. The `eager_input_streaming` field used in scenarios 1 and 2 is set on a tool definition; it makes the tool's input stream as it is generated, and the client then has to validate that input before running the tool.

**1.** A document tool with `eager_input_streaming: true` runs well on Vertex AI, but a Haiku 4.5 deployment on Amazon Bedrock returns a 400. Is Bedrock unsupported?

*Solution.* No. The field is offered for all models on Amazon Bedrock, as it is on the Claude API, Vertex AI, Microsoft Foundry, Claude Platform on AWS and Claude Models on Google Cloud (Anthropic managed). Older Bedrock deployments (Opus 4.5 / 4.6, Sonnet 4.0 / 4.5, Haiku 4.5) have returned a 400 on it, though. Drop the field on the deployment that fails.

**2.** You inherit code with a custom `base_url`, and nobody knows what sits behind it. Should you add the field?

*Solution.* Leave it off. A gateway or proxy may reject it, so add it only once the upstream is confirmed to be the real API.

**3.** A single response requests both `get_weather` and `send_email`, while your handler expects one call. Is something broken?

*Solution.* No, since Claude may request multiple tool calls per response by default. To allow at most one, add the flag below, which can accompany any `tool_choice` value:

```json
{"type": "auto", "disable_parallel_tool_use": true}
```

**4.** A script forces a tool call with `tool_choice` `any` purely to obtain JSON, and it must move to Claude Mythos 5.2. What changes?

*Solution.* Claude Mythos 5.2 rejects `any` and `tool` with a 400. Replace the forced call with structured outputs (`output_config.format`).